The knowledge-wiki quickstart in anthropics/claude-quickstarts can be set up two ways. Its README calls letting Claude drive the setup the fastest path:

```bash
cd managed-agents/knowledge-wiki
claude "walk me through setting up the knowledge-wiki quickstart"
```

The manual route installs the requirements, sets `EDGAR_USER_AGENT` to a name and email because the SEC asks for a contact, fetches the `core` tier (8 filings, 2.8 MB of text, the recorded run), and opens the notebook:

```bash
pip install -r requirements.txt
export EDGAR_USER_AGENT="your-name your-email"
python3 fetch_data_room.py --tier=core
jupyter lab distill_documents_into_knowledge_wiki.ipynb
```